Command strings in the Zoom Video SDK command channel have a different type on each platform. Web uses a JavaScript string, Linux uses `const char*` (UTF-8) and Windows uses `const wchar_t*` (wide). For commands sent between Web and the native SDKs, the Zoom plugin in Anthropic's knowledge-work-plugins repository recommends JSON strings as the message format. On Web its example builds one like this:

```javascript
const message = JSON.stringify({ type, data });
```